**Paused on the 19th, with customers waiting**

Wedding season pushed a toast-writing app to the most its plan allows in a month, and calls to Claude Models on Google Cloud (Anthropic managed) are paused with nearly two weeks left. The app has hit its usage tier's monthly spend cap, and the founder can't wait for the next month.

A request for higher limits covers both restoring access early and raising the cap. In the Claude Console, the founder opens the **Rate limits** page, clicks **Request higher limits**, and completes every field. The need for a larger cap belongs in **What are you building, and why do you need higher limits?**. Anthropic Support reviews the request after **Send request** is clicked.

The form is closed to organizations with HIPAA readiness, a zero data retention (ZDR) arrangement, or customer-managed encryption keys (CMEK) turned on. Those organizations contact their Anthropic account representative or sales.